A token provider is a function given to an Anthropic SDK that returns a fresh identity token for Workload Identity Federation (WIF), the exchange that yields a Claude API access token. It matters on Google Cloud because Google identity tokens expire after roughly 1 hour. Before expiry, the SDK calls the provider again and repeats the exchange automatically. Shell scripts must handle this themselves: one that runs longer than the access token's `expires_in` has to refresh on a timer and redo the exchange.